A copied sample query for Security posture is missing its time range, and you have to supply one. Choosing `created_at` for that range is the wrong default, because a Compliance API Activity Feed activity can reach your security information and event management (SIEM) system late. Start the range at the rule's last completed run and measure it by when you stored each activity, unless the rule says otherwise. Anthropic's samples name that storage time `stored_at`.